Finding replacement parts for vintage motorcycles is usually routine searching, but now and then one lookup in a restoration shop's agent runs up a large Claude API charge. The developer wants protection against those spikes.

The orchestrator pattern is a candidate: a frontier Claude model plans the work and delegates bulk pieces to cheaper worker models. On routine search work, Anthropic found that it paid as tail insurance, at about half the average cost and less still at the expensive tail, meaning the costliest tasks.

The result has a limit, because it reversed on the harder full set. The developer therefore validates the orchestrator as an architecture change, on an eval that includes the obscure parts as well as the common ones. If a lookup is one dependent chain or fits a single context, the coordinator's model alone at lower effort came out ahead in every such measured case.